**Two approvals for the same tool call: does the latest win?**

*We have two clients watching one Claude Managed Agents session. I assumed that if both answer an approval, my Python loop should go with the most recent one.*

Anthropic's Python reference tool loop (beta sessions API, Python 3.11+, `anthropic` 2.19.0+) does the opposite. The first processed `user.tool_confirmation` event for a call is the decision, whoever sent it, and later confirmations leave it unchanged. The code gets this from `setdefault`, which writes a value only when the key is absent:

```python
case "user.tool_confirmation":
    states.setdefault(event.tool_use_id, event.result)
```

In that line, `states` is a dictionary from call ID to the call's state, and `event.result` is `"allow"` or `"deny"`. Confirmations without `processed_at` never reach it. Because the sender doesn't matter, another client or an earlier run of your process can supply the approval.